A language school wants teachers to choose a theme and a language in its Zoom App ahead of time and find those choices applied when class starts. The school's developer needs a sequence of messages that carries them over.

The Zoom plugin in Anthropic's knowledge-work-plugins repository calls this the "Pre-Meeting Settings" pattern: settings are configured in the main client instance and used during the meeting. After both instances call `zoomSdk.connect()`, the meeting instance posts `request-settings` from its `onConnect` listener. The main client instance's `onMessage` listener replies with a `settings` message, and the meeting instance applies the received data.

```javascript
// Meeting instance
zoomSdk.addEventListener('onMessage', (event) => {
  const msg = JSON.parse(event.payload);
  if (msg.type === 'settings') {
    settings = msg.data;
    applySettings(settings);
  }
});
zoomSdk.addEventListener('onConnect', async () => {
  await zoomSdk.postMessage({
    payload: JSON.stringify({ type: 'request-settings' })
  });
});

// Main client instance
zoomSdk.addEventListener('onMessage', async (event) => {
  const msg = JSON.parse(event.payload);
  if (msg.type === 'request-settings') {
    await zoomSdk.postMessage({
      payload: JSON.stringify({ type: 'settings', data: settings })
    });
  }
});
```